Resolving credentials and translating requests are jobs that every platform client in the Claude SDKs performs for itself. Since each one does both, the contributor file CLAUDE.md in the anthropic-sdk-typescript repository says that "they are copies as well." The words "as well" put the platform clients in the same group as the SDK's stable and beta code, whose generated types and hand-written helpers are parallel copies.